Decryption happens at one point when a claude.ai member's connector call travels through a Claude Enterprise MCP tunnel to a private Model Context Protocol (MCP) server. The request enters the network over a standing connection that the tunnel client opened outward to Anthropic, and the tunnel client hands it on in encrypted form. The next component decrypts it, looks up the route and sends it to the server, and the reply retraces the same hops. That component is the proxy, `mcp-proxy`.